**A `verdict` line: what it proves and what remains**

Rafael runs IT for a marketing agency whose staff can choose among several models through the company gateway. His first trial looked successful, and he is ready to announce that the provider's safety review works.

In the Claude Desktop diagnostic report, a `verdict` line among the `cli_api_auto_mode_server_check` entries does mean his gateway passes the provider's Auto mode review through. A verdict is the provider's decision on one of Claude's actions. Rafael still has two things to do. If the report also shows a `no_verdict` line, he follows the fix for its `reason` first. Then he repeats the test, in a new session each time, with every model his users can select, because the provider also has to run the review, and one model's result doesn't cover the others.